After a board meeting, a club secretary corrects several misheard names and figures in the saved notes. The summary was generated before those corrections, and he wants it refreshed without losing his edits.

Minutes Conversation Memory, a Claude marketplace plugin that stores conversations as markdown on the user's machine, can re-run its AI pass on edited meetings and memos. Its listing names three properties of that re-run. Output is preview-first, so the new result is shown before it is applied. Writes are backup-on-apply, so a backup is made when the change is applied. Merges are edit-preserving, so the user's own edits are kept.

The secretary can therefore re-run the pass on the corrected meeting, review the preview, and apply it with a backup made and his corrections retained.